A project coordinator at a nonprofit has thirty minutes with the communications team and a pile of unresolved points about how the organization should sound. He needs to know which ones to raise first.

If the guidelines follow the template in Tribe AI's Brand Voice plugin for Claude Cowork, the sorting is already built in. Its section "Open Questions for Team Discussion" has three tiers:

```markdown
### High Priority (blocks guideline completion)
### Medium Priority (improves quality)
### Low Priority (nice to have)
```

High Priority questions are the ones that prevent the guidelines from being completed. Medium Priority questions improve quality when answered, and Low Priority questions are nice to have. All three tiers use the same entry format. With limited time, he can start the meeting with the High Priority tier, since those items block completion.